`CLAUDE_CODE_DISABLE_1M_CONTEXT=1` changes where Claude Code compacts by default on models that have a native 1M context window. With the variable set and no auto-compact window of your own, a session on such a model, for example Sonnet 5 or one of the Fable models, compacts the conversation at the 200K boundary.

```text
CLAUDE_CODE_DISABLE_1M_CONTEXT=1
```